Async tools are a feature of the Claude Messages API for custom tools that are slow to finish. With them, an application replies to a slow tool call immediately instead of holding its reply until the work completes. Claude carries on working in the meantime. Once the tool's real output exists, the application delivers it to Claude as a later result for the same call.